The team behind an interactive-fiction app gets word that Anthropic has sent them a Safety Case, a review item that they have 7 calendar days to investigate and answer. The developer on duty pulls the record and finds a policy category, a workspace ID and a short array of IDs, but no conversation text.

The text comes from a second request. In the Safety Cases API, a beta part of the Compliance API, the `transcripts` field lists the flagged messages, and each entry carries an `item_id`:

```json
"transcripts": [
  {
    "item_id": "msg_01XFDUDYJgAACzvnptvVoYEL",
    "user_profile_id": null
  }
]
```

Investigating the case means reading those messages one by one. With the Python SDK, the developer passes each `item_id` to `client.beta.compliance.review.items.retrieve()`. On Claude Platform, an access token with the `flagged_messages:read` scope makes that read.